Do any of your own Kubernetes network policies allow cluster DNS? If so, take the sandboxes of self-hosted Claude Managed Agents out of those policies first. Next, look for node-level DNS: it must be disabled on the nodes that run sandboxes, since reaching it makes a sandbox fail its startup checks. Clusters on Azure Kubernetes Service (AKS) have a further set of AKS requirements to satisfy. All three are prerequisites for installing the egress gateway, `cma-egress`, which sandboxes use in `gateway` mode.